To connect a customer-facing agent to fulfillment, policy, order, preferences, cart, and catalog services, a developer implements one backend interface on top of them, and the agent uses that interface to reach the business. Order placement and money movement are left off it entirely, with no method for either action. This is how the shopping agent is wired in Claude for commerce, the open-source reference implementation for building commerce agents on Claude.